**Claude Haiku 4.5 still takes a prefill, so can I combine it with anything?**

Not with everything. A prefill is text you write in an `assistant` message and place last in `messages` for Claude to continue. Claude 4.5 and earlier models accept one unless the model is retired on your platform, but three limits apply in the Claude Messages API:

| The request has a prefill and... | Result |
| --- | --- |
| the prefill ends with whitespace | 400 error |
| `output_config.format` is set (structured outputs) | 400 error |
| `thinking.type` is `enabled` (extended thinking) | No error, but thinking is treated as off |

The third case is the easiest to miss because the call succeeds. All other Claude models reject any prefill with a 400 error.